**Scoping a computer use agent's permissions**

Permission scoping, one of the practices in Anthropic's May 2026 article "Best practices for computer and browser use with Claude," means limiting what the agent can do to what its workflow needs. If the workflow doesn't require file downloads, the agent shouldn't have access to download files. If it doesn't need to send emails, it shouldn't have an email client. Anthropic's reasoning is that reducing the blast radius of a successful prompt injection is as important as preventing the injection itself.